**Other command-line tools let me paste the redirect URL when I'm on a remote box. Why not offer that for Claude sign-in over SSH?**

Sign in with Claude (beta) rules it out. An app that waits for the sign-in's result must never let anyone paste in the callback's URL, or a code taken from the callback. The rule holds on both routes: when the app runs the sign-in itself, and when it opens your own login page.

SSH has a different answer. A CLI can use a local redirect URI to receive the callback, and for a CLI over SSH you have the user forward that URI's port. The callback then reaches the CLI through the redirect, and the CLI checks `state` and `iss` as usual.